Before a host can poll for sessions, three resources and one key have to exist. The agent, self-hosted environment and memory store come from `ant apply .`, which writes their IDs to `claude-lock.json`. The key is minted in the Console under Environments, the environment in question, Keys, and goes into `ANTHROPIC_ENVIRONMENT_KEY` in a `.env` file made with `cp .env.example .env`. With that done, `./start.sh` builds the image and stays running as the poller. These steps set up the docker-memory demo in Anthropic's claude-quickstarts repository.